**Our agent keeps revising a CSV export in Claude Managed Agents, and the grader's feedback changes direction every round. The rubric has lines like "data looks good." Could that be the cause?**

Very likely. In Claude Managed Agents (beta), an outcome runs an iterate, grade, revise loop in which a separate grader scores each rubric criterion independently. A line like "data looks good" gives the grader nothing definite to check, and vague criteria produce noisy loops. Rewrite each line of the `user.define_outcome` rubric as an explicit statement that can be graded by itself:

```markdown
- CSV has a numeric `price` column
- The first row is a header row
- No row has an empty `price` value
```

Each of those can be judged met or unmet without leaning on the others, so the per-criterion gaps fed back to the agent point at something concrete.